**Tool use by an interactive connector's app**

An interactive connector's app, displayed by Claude inside a conversation, can use its own connector's tools without a prompt, for instance when a user selects something in it. It does so within the access that the user allowed when connecting the connector. The change can happen in the service immediately, so a user should check what a button does before selecting it, just as on the service's own site.